Clearing a spend cap and putting it back later is impossible on an individual Claude Managed Agents session, yet it is permitted one level up. A team that fires a weekly report agent on a schedule can remove the cap from the scheduled deployment and add it again afterward. While it is set, each fired session receives a copy of it. This clearable, re-addable cap is the deployment budget.